**Q: Our Claude organization has CMEK enabled. Does Claude Tag work with that, or are we stuck?**

Claude Tag, which puts Claude to work in your Slack channels, isn't permitted in a Claude organization that uses customer-managed encryption keys (CMEK). The same holds for two other configurations: Zero Data Retention (ZDR), and Anthropic's HIPAA configuration for Claude Code and Cowork in local mode. Any one of the three rules Claude Tag out for that organization.

You may still have a route. If your other Claude products need CMEK, ZDR or that HIPAA configuration, ask your account team about a separate Claude organization to hold the Slack pairing.